Imagine that Claude hits `max_tokens` halfway through the text argument of a file-writing tool. The shortened argument is still a string, so schema validation can accept it, and `@anthropic-ai/sdk` versions older than 0.121.0 would run the tool anyway. To prevent this in a streaming TypeScript beta tool runner loop, await each turn's `finalMessage()` and leave the loop if a tool call is present and the turn ended for any reason except `tool_use` or `pause_turn`. That reason is found in `stop_reason`.

```typescript
for await (const messageStream of runner) {
  const message = await messageStream.finalMessage();
  const called = message.content.some((b) => b.type === "tool_use");
  if (called && message.stop_reason !== "tool_use" && message.stop_reason !== "pause_turn") break;
}
```